A finance analyst at a retail chain is drafting requirements for an assistant that would answer colleagues' questions about sales figures, and he wants to see what a comparable company asked for. In the Claude Platform case study on L'Oréal, the requirement was sophisticated reasoning for complex analytical and financial tasks involving math, coding and SQL generation, SQL being the language used to query databases. This mattered particularly for conversational analytics, in which employees ask questions in natural language and receive accurate insights. L'Oréal also had wider goals. It sought to boost productivity by eliminating repetitive tasks so that employees could focus on higher-value work, and it aimed to accelerate time-to-market, gain market share and speed formulation research.